**Decision guide: where to make the fix for a risk detection problem on self-hosted Managed Agents**

Risk detection on a self-hosted Managed Agents server reviews sessions, emails about new high-risk ones that a daily check finds, and can pause agents. Its problems are fixed in different places, so start by deciding where the change belongs.

**Go to an administrator when an agent is paused.** Resuming is limited to administrators whenever the pause came from risk detection or from an administrator. An agent page that shows no **Resume** points to something else: risk detection might be off on that server, so check the causes that keep it out of the console, such as `risk_detection.serve` set to `false`.

**Change the mail server when it lacks a capability.**

- For `the server offers no sign-in form this sender can use`, the mail server needs `PLAIN` or `LOGIN` sign-in turned on.
- For `the server does not offer the upgrade`, you need STARTTLS, the upgrade of a connection to TLS. A different mail server or a different port that offers it will do.

**Change the certificate or the trust setup when the issuer is unknown.** The message is `the certificate is signed by an authority this host does not trust`. Choose between a certificate from an authority that your server trusts and configuring your server to trust your own certificate authority.

**Change your own settings file when it repeats itself.** The text `a key is written twice` tells you that two sections carry the same name. Combine them into one.